**We run a research agent on Claude that piles up tool results for hours. Which platform feature targets how long each response takes to start?**

Look at message threads, a beta feature of the Claude Messages API. It is meant for long-running agents that want a faster time to first token (the delay before Claude's reply begins), and long conversations are where it pays off most. Your first request sends the full conversation, system prompt and tools. Each request after that carries only the new messages plus the `id` of the previous response. The feature uses the `message-threads-2026-08-12` beta header. Threads are short-lived and best-effort, so the agent still needs its own copy of the history in case it has to start a new thread.